**What is stored outside Azure when Claude for Microsoft 365 runs on Foundry**

Safety classifier scores, identifiers, and usage and billing records are operational data with no prompts or completions in them, and they sit on Anthropic's systems outside Azure. The prompts and completions themselves are processed by Anthropic on Azure infrastructure, which is also where retained content is kept, including anything flagged by Anthropic's safety systems for Anthropic's review. This division describes the Claude for Microsoft 365 add-ins when they use a Microsoft Foundry deployment hosted on Azure.